**Q: Will going append-only for Claude Opus 5.6 hurt our prompt cache hits? We change both instructions and tools mid-conversation, and we're on Claude Sonnet 5 today.**

Two common append-only patterns keep your prompt cache hits on Claude Opus 5.6. For new instructions, append a `role: "system"` message to the conversation, which requires a supported platform. For tools, add or remove them in a system message. The tool pattern is in beta and needs the beta header for your platform.

Timing matters in your case. Claude Sonnet 5 doesn't support appended `role: "system"` messages, and neither do Claude Opus 4.7, 4.6, 4.5, or 4.1. From any of those models, make the instructions change at the moment you switch to Claude Opus 5.6.